**Very large pull requests in Claude Approvals**

Thousands of changed files do not stop Claude Approvals from evaluating a pull request, though size can cause two problems, and dividing the work into smaller pull requests solves both. First, a classifier that the policy's conditions depend on may report `incomplete` instead of an answer. Second, the file count may be more than Approvals can list. When the policy is enforced, that second case puts the **Claude Approvals** check at **Action required** in GitHub, titled **Change too large to evaluate**.